A continuous-integration job for a spreadsheet-formula assistant on Claude Haiku 5.5 turns green whenever a replay finds no lost reasoning. It has been green for weeks, and the maintainer wonders what that actually certifies.

It depends on the test data. The job measures preserved thinking, the Claude API check under which editing an earlier turn invalidates every later `thinking` block. Zero breaks is the desired result only on a test slice that replays thinking on most turns. On any other slice a zero is a broken measurement, because the check had little or nothing to verify.

The maintainer should read the replayed-thinking count first on every run. `drop_block_probe.py --dry-run` prints how many blocks will be replayed, and the probe warns when a conversation's maximum count is zero. If few turns replay thinking, the slice needs recapturing before green means anything.